**The ActiveCampaign Plugin for Claude: An Overview**

The ActiveCampaign plugin appears in the Claude marketplace as a way to do marketing automation, CRM (customer relationship management) and email marketing powered by ActiveCampaign. Its listing says that users can manage contacts, campaigns, automations and deals, and get AI-powered marketing insights, all from Claude.

The plugin's contents fall into three groups. The first group has six components, each covering one area of marketing or sales work: `automation-builder`, `campaign-strategist`, `contact-operations`, `deals-crm`, `deliverability-advisor` and `reporting-analyst`. The second group consists of five slash commands, whose names begin with a forward slash: `/audience-health`, `/automation-audit`, `/campaign-report`, `/deal-pipeline-review` and `/weekly-digest`. The third group is a pair, `data-operations` and `marketing-planner`.

The two members of that pair differ in whether they change anything. `data-operations` carries out bulk contact operations, meaning changes applied to many contacts at once: mass tagging, list migration, field cleanup and data import. According to the listing, it "always previews changes and warns about automation triggers before executing."

`marketing-planner` makes no changes. It builds multi-step marketing plans, among them 30/60/90-day plans, quarterly calendars and launch plans, and grounds them in real data from the ActiveCampaign account. The listing describes it as read-only, so it produces a plan and does not execute it.